A connection string for the self-hosted Claude Managed Agents server on Kubernetes names a user and a database that an administrator creates beforehand:

```yaml
database:
  url: host=10.20.0.5 port=5432 user=cma_server dbname=cma_server sslmode=require require_auth=scram-sha-256
```

Use your own database address, and keep `require_auth` only if passwords are stored as SCRAM. To create what the string refers to, open an administrator connection (`psql` works) and run `CREATE ROLE cma_server LOGIN PASSWORD '...'; GRANT cma_server TO CURRENT_USER; CREATE DATABASE cma_server OWNER cma_server;`, where `...` stands for the `PG_PASSWORD` generated during the install. Role and database share one name, `cma_server`.